The UI5 Modernization plugin, a claude.com marketplace toolkit for SAPUI5 and OpenUI5 applications, supports three verification modes. Full autonomous mode runs automated build and test with up to three self-remediation retries. Half autonomous mode runs build and test with user decision points. Manual mode is summary-only and is intended for external verification.